Leopold is porting a credential check from his company's AWS tooling to Google Cloud (Anthropic managed). The AWS version passed the workspace ID in a header, and he is working out where that value belongs now.

In the Google Cloud (Anthropic managed) example for the Claude API's beta Retrieve a Credential endpoint, the project and the workspace ID are both part of the URL path:

```
https://claude.googleapis.com/v1/projects/$ANTHROPIC_GOOGLE_CLOUD_PROJECT/locations/global/workspaces/$ANTHROPIC_GOOGLE_CLOUD_WORKSPACE_ID/invoke/v1/vaults/$VAULT_ID/credentials/$CREDENTIAL_ID
```

The host is `claude.googleapis.com`. The project follows `projects/`, the location is `global`, and the workspace ID follows `workspaces/`. After `invoke` comes the usual `/v1/vaults/$VAULT_ID/credentials/$CREDENTIAL_ID` path, which names the vault and then the credential. Leopold moves the workspace value into the URL, matching the Google Cloud example, which sends no `anthropic-workspace-id` header.